An operations director at a wealth management firm has to explain to the partners what they would actually get from Anthropic's product for advisors. The answer has two parts, because Claude for Financial Advisors has two components. The first is connectors, which let Claude access the custodians, asset managers and wealth technology providers that advisors rely on most, so an advisor can work with a client's information in one place. The second is skills, which use that information to help with specific tasks like meeting prep, portfolio analysis and compliance checks. Connectors supply the client information and skills put it to use. One partner asks whether the skills replace an advisor's way of working. Anthropic describes them as "always in service of the advisor's own judgment and style."